**Turned on the sandbox in Claude Code. Where can commands write now?**

Two places by default: the folder you started Claude Code in, and a temporary folder that Claude Code creates. Bash sandboxing has your operating system limit Claude's shell commands, so a write to any other location can fail with an error. A file created directly in your home folder is a typical case.

The writable folder depends on where you launched. If you start Claude Code in `~/my-app`, sandboxed commands can write to `~/my-app`. Keep in mind that this limit covers shell commands only. Claude Code's built-in Edit and Write tools aren't limited by the sandbox and follow your permission rules and permission mode.